**Q: A user of our Zoom Meeting SDK app hears an echo. I've been telling people to put on headphones. Is that actually the recommended fix?**

Yes. The Meeting SDK troubleshooting guide in the partner-built Zoom plugin, in Anthropic's `knowledge-work-plugins` repository, links echo to a lack of echo cancellation and gives headphones as the solution. It lists two other audio problems with different fixes. If someone can't hear anything, audio may not be connected, and the solution is to join audio. If someone is muted, the possible cause is the user's own mute setting, so check the mute state. Headphones are the guide's answer only for echo.